**Setting up the OpenAI SDK compatibility layer**

The OpenAI SDK compatibility layer lets an official OpenAI SDK talk to the Claude API after three settings are changed. The base URL becomes `https://api.anthropic.com/v1/`. The OpenAI key gives way to a Developer API key from the Claude Console. The model name becomes the name of a Claude model, such as `claude-opus-5-6`. In Python, the first two changes appear where the client is built:

```python
import os

from openai import OpenAI

client = OpenAI(
    api_key=os.environ.get("ANTHROPIC_API_KEY"),
    base_url="https://api.anthropic.com/v1/",
)
```